Why would an invite to a Claude Console organization still fail with a 403 and `api_key_sensitive_actions_disabled` after an admin signed in with the `ant` CLI and got an access token? Inviting someone is an Admin API sensitive action (a request that can change access, weaken protections or move data), and the error says an API key was sent instead of the token. Given both credentials, the `ant` CLI and the SDK pick the key. The token is used once the leftover key is gone, so unset `ANTHROPIC_API_KEY` and retry.